**Planning doc asks me to pick a "tier" for each workload we send to Claude: a live chat product, a prototype, and an overnight summarization job. What are my choices?**

Anthropic has three service tiers on the Claude API, meant for trading off availability, performance and predictable costs. Note that service tiers are marked legacy.

- **Standard** is the default, suited both to piloting and to scaling everyday use cases. It fits your prototype and your chat product.
- **Batch** is best for asynchronous workflows that can wait, or that benefit from running outside your normal capacity. The overnight job belongs here.
- **Priority Tier** is open only to organizations that already hold a capacity commitment, so it is an option for the chat product only if yours has one.